**Q: I run our Claude Code self-hosted runner pools. What gets recorded when pools change, and when an admin manually shuffles a session in the queue?**

Pool lifecycle has three types in the Claude Compliance API: `claude_code_runner_pool_created`, `claude_code_runner_pool_updated` (the pool's settings were updated) and `claude_code_runner_pool_deleted`. Manual queue changes use `claude_code_runner_pool_session_queue_updated`, which records an admin changing a session's position in its pool's queue in one of three ways: requeuing it onto a different runner, dismissing it from the queue, or re-admitting it for another runner provisioning attempt.

```
GET /v1/compliance/activities?activity_types[]=claude_code_runner_pool_session_queue_updated
```